A developer building an agent for a small accounting office notices that the ledgers on screen are set in tiny print. She wonders whether she has to switch something on before the agent can get a closer view, and whether she can adjust the individual parts of the tool separately.

With `computer_toolset_20260801`, the generally available version of Anthropic's computer use tool, she does not need to turn on the closer view herself. Anthropic's claude.com changelog states that zoom is on by default in this version. For her second question, the changelog says that each member of the toolset can be configured through `configs`. Her starting point is therefore an agent with zoom already active, and `configs` is the place where she sets options for any one member of the toolset.